`memory.py` is the memory module of `commerce_common`, the package that the shopping and merchant agents of anthropics/commerce-agents have in common. Five things are kept in it: the `MemoryStore` contract, the write filter, `validate_fact`, extraction and `MemoryRuntime`. The types `MemoryFact` and `MemoryCategory` are not defined there. They come from a separate module, `types.py`, which also defines `ClockContext`.